**Q: I disputed my Claude charge with my bank last week. Can Claude's support refund me now to speed things up?**

Not while the dispute is open. Claude's Support team cannot process a refund during a pending dispute, because the disputed funds are pulled back immediately. That leaves you two options. You can keep working with your bank until the dispute over the paid Claude plan payment is resolved. Alternatively, you can withdraw the bank dispute, which allows Anthropic to process a refund. If you want the refund to come through Claude's Support team, the withdrawal has to happen first.